A museum's archive team wrote a Ruby script that asks Claude to caption scanned photographs. To use more CPU cores, they want to split it into child processes with `fork`, partway through a run, while the parent is still waiting on several replies.

The Anthropic Ruby SDK sets a condition on that plan. An `Anthropic::Client` instance is fork-safe only when it has no in-flight HTTP requests, meaning requests that were sent and have not finished. The script should therefore fork before it starts sending, or wait until every outstanding call has completed.

Threads are a different matter, because `Anthropic::Client` instances are threadsafe and several threads can share one. That guarantee covers the client only. Unless otherwise specified, the SDK's other classes have no locks around their underlying data structures, so the team shouldn't assume that those objects are protected when threads share them.